`npm root -g` prints the global npm package directory, and on macOS or Linux it locates the folders to delete after an `ENOTEMPTY` error while updating or reinstalling Claude Code:

```bash
rm -rf "$(npm root -g)/@anthropic-ai/claude-code"
rm -rf "$(npm root -g)/@anthropic-ai/.claude-code-"*
```

The second command removes leftover temp directories; Zsh's `no matches found` means none existed. If the directory on the `npm error path` line isn't under `npm root -g`, for example after switching Node versions with nvm, delete the directories the error names instead. Then reinstall.